**Q: I read that only the host can mute everyone through the Zoom Windows Meeting SDK, and that it uses the same call as muting yourself. Have I got that right?**

Yes, according to the Zoom plugin's Windows Meeting SDK guide. Both use `MuteAudio` on the audio controller, `IMeetingAudioController`. To mute the local user, the guide calls `audioCtrl->MuteAudio(0, true)`, where the user ID is 0 or one's own ID, and `audioCtrl->UnMuteAudio(0)` unmutes. To mute all participants it calls `audioCtrl->MuteAudio(0, false)`, which it marks as host only. In that call userId 0 stands for all, and `false` means participants may not unmute themselves.

```cpp
audioCtrl->MuteAudio(0, true);   // mute self
audioCtrl->UnMuteAudio(0);       // unmute self
audioCtrl->MuteAudio(0, false);  // host only: mute all
```